Some developers would rather read a Claude Managed Agents session in the Claude Console's session viewer than in terminal output. Version 1.32.0 of the `ant` CLI (September 10, 2026) covered that preference: it could serve the viewer locally and open the session there in place of the terminal. To get this behavior, pass `--web` when you run `ant beta:sessions connect`.